A newsletter platform lets an agent call a function that emails subscribers, and an editor can reject any send. The project's requirements file pins a version of the `anthropic` package chosen some time ago, and the developer is about to have the SDK execute the function automatically.

That pin should be updated first. The session tool runner for Claude Managed Agents, `client.beta.sessions.events.tool_runner` in the Anthropic Python SDK, runs allowed custom tool calls and sends their results. A custom tool is one declared on the agent and executed in the developer's code. An older runner can run a custom tool call that was denied, so the runner should be used with the latest SDK.

For this platform, an outdated runner could email subscribers even after the editor's rejection went out as `"deny"`. The developer should move the pinned `anthropic` version to the latest release before deploying.